Amara's Python budgeting app lets Claude use a calculator, and her second calculation sometimes finishes before the first. She has started writing sorting code to force the answers back into their original sequence, worried that Claude will mix them up.

The Claude API pairs results with requests by ID. When Claude requests several tool calls in one response, each gets a unique ID, and each tool result block must repeat it in `tool_use_id`. Suppose call `ab3` asks for 10 + 10 and call `po9` asks for 30 + 30. The results can come back reversed:

```python
{"type": "tool_result", "tool_use_id": "po9", "content": "60", "is_error": False}
{"type": "tool_result", "tool_use_id": "ab3", "content": "20", "is_error": False}
```

Claude still knows that 60 answers `po9` and 20 answers `ab3`. Amara can drop the sorting, provided every ID matches its request.